**Before you send null: which budget removals can be undone**

Sending a null `budget` in Claude Managed Agents (beta) looks the same for a deployment and for a session, yet the results differ.

**On a deployment, it is reversible.** Clear the budget with `"budget": null` and set a new one whenever you like.

**On a session, it is final.** The cap disappears and the work it paused resumes. Trying to attach a budget afterward returns a 400 error, the same result as adding one to a session that was created without it.

```python
# Python: one-way for a session
unbudgeted_session = client.beta.sessions.update(session.id, budget=None)
```

For a paused session, changing the cap is usually the better move because it keeps a ceiling in place. The new value has to exceed the list cost (spend at public list rates) the session has consumed; an equal or lower figure gets status 400.

One situation leaves removal as the only exit. When a session's usage comes to include a model with no list price, its spend cannot be measured. It can pause with `stop_reason` `budget_reached`, and budget changes are rejected. Removing the budget resumes it, uncapped from then on.

The null value by client:

| Client | Form |
| --- | --- |
| Python | `budget=None` |
| TypeScript | `budget: null` |
| Ruby | `budget: nil` |
| C# | `Budget = null` |
| Java | `.budget(Optional.empty())` |
| Rust | `.budget(Nullable::Null)` |
| Go | `Budget: param.NullStruct[anthropic.BetaManagedAgentsBudgetLimitParam]()` |
| PHP | `requestOptions: ['extraBodyParams' => ['budget' => null]]` |
| CLI | `--budget null` |